Failed organization checks in a session that otherwise started normally are what you get when the machine has nothing but an API key or a third-party model provider while you set up a Claude Code self-hosted environment, a Team and Enterprise public beta. To avoid this, first sign in as an account with the Owner role:

```bash
claude auth login
```

That Owner sign-in is what the guided setup, `claude self-hosted-runner setup`, depends on.